**Claude Mythos 5.1 came out in September 2026, so it should know about a library release from August 2026, right?**

Don't count on it, because the release date and the cutoffs are different dates. Claude Mythos 5.1 was released on September 1, 2026, but its training data cutoff is June 2026. Its reliable knowledge cutoff is June 2026 as well. That second term means the date through which the model's knowledge is most extensive and reliable. An August 2026 library release falls after both cutoffs, so include the relevant material in your prompt if you want Claude Mythos 5.1 to work from it. The 1M-token context window gives you room for that.